The sandbox host in the openshell-policy architecture (anthropics/claude-quickstarts) holds the environment key and the gateway client certificate. It runs `start.sh`, whose `ant beta:worker poll` claims Claude Managed Agents work with the environment key; `../openshell/on-work.sh` with `dispatcher/hook.sh`; the OpenShell gateway; `agentpolicy grow`, the reviewer service; `agentpolicy collect-audit`, the audit collector; and `openshell-prover`. The operator side is separate and uses its own API credential, and the policy owner signs `ceiling.yaml`.